The model × effort cost walk is a search for the cheapest Claude configuration that still meets a quality floor on an eval. Each cell pairs a model tier with an effort level. The walk enters at a high new-generation tier at low effort, steps down a tier on a pass, and steps up in effort on a fail. Replayed against a measured migration on an ordinary-workload eval, it reached the eventual winner in two cells: the entry cell passed at low effort, and the tier below passed at low effort once the prompt was clean.